A developer building a recipe assistant has the same snippet pasted above every place her app sends a message: load the cook's saved notes, then send. She wants one piece of code that runs at that moment every time.

The Claude Agent SDK for Python has an event for that moment. Hooks are Python callbacks that the SDK fires automatically on lifecycle events, and the `UserPromptSubmit` hook fires every time a user message is about to be sent to the model. She registers it through the `hooks` option of `ClaudeAgentOptions`, keyed by event name:

```python
hooks = {"UserPromptSubmit": [memory_hook]}
```

Here `memory_hook` is the name used in the guided demo of Anthropic's Agent SDK workshop, where the hook is an async function wrapped in `HookMatcher` that reads saved memories. The SDK triggers it, so it doesn't depend on the model deciding to call anything.